How does an application know whether to run another shell command or stop? Each time it hands output back, Claude either asks for a further command in the same session or finishes. Handing output back in the Python SDK means a new `client.messages.create` call with the same `tools=[{"type": "bash_20250124", "name": "bash"}]`, resending the original user message and the assistant's `tool_use` turn, then adding a `user` message whose `tool_result` has the matching `tool_use_id`. The signal that keeps this Claude API bash tool cycle going is a `stop_reason` of `tool_use`.